`create_sdk_mcp_server` is the Python Claude Agent SDK function that exposes `@tool` functions to an agent through `mcp_servers`:

```python
@tool("get_weather", "Get the current weather for a city.", {"city": str})
async def get_weather(args: dict) -> dict: ...

mcp_servers={"weather": create_sdk_mcp_server("weather", "1.0", tools=[get_weather])}
```

When this tool migrates to Claude Managed Agents (beta), the wrapper drops out. The tool becomes an entry of type `custom` in the agent's `tools` list, keeping its name and description, and `{"city": str}` is rewritten as JSON Schema:

```python
{"type": "custom", "name": "get_weather",
 "description": "Get the current weather for a city.",
 "input_schema": {"type": "object",
                  "properties": {"city": {"type": "string"}},
                  "required": ["city"]}}
```